Two checks are still uncleared on a nonprofit bookkeeper's list: one written 12 days ago and one written 45 days ago. She wonders whether either needs her attention this week. The aging analysis in the reconciliation skill of Anthropic's finance plugin treats them differently. The 12-day check falls in the 0-30 day bucket, labeled "Current", and is only monitored, because an item that young is within the normal processing cycle. The 45-day check falls in the 31-60 day bucket, labeled "Aging", and the action changes to investigation: she should follow up on why it has not cleared. So she leaves the first check alone and starts asking questions about the second. The skill supports reconciliation work without giving financial advice, and its output calls for review by qualified financial professionals before sign-off.